Ingrid, an office manager, has gotten used to tagging Claude in the company's general channel for everything. Today she has three requests: a supply order for the team, a task involving material restricted to a small planning group, and some rough notes meant only for herself.

Claude Tag works in different places, and visibility decides which one fits. Everyone in a public channel sees the work that Claude does there. The supply order suits the public channel, where colleagues can see, correct, and continue it. The planning group's material belongs in a private channel, which is the place for restricted information. Her own notes belong in a direct message (DM), the place for work that only she should see. Ingrid sends each request to Claude in the matching place instead of posting all three in the general channel.